**Now that CI can authenticate, can it take over the setup configuration as well?** I applied the workspace, service account, issuer and rule by hand with the Anthropic Terraform provider. I'd love for the team's GitHub Actions workflow to run that same configuration from here on. The rule has `oauth_scope = "workspace:developer"`.

With that scope it can't. A workflow running Terraform under a `workspace:developer` federation rule can manage resources inside its workspace. The workspace itself, the service account, the federation issuer and the federation rule are organization resources on the Claude API, and they're outside what that scope covers.

Let the workflow handle what lives in the workspace, and apply the organization resources with an organization-level credential, such as the profile from `ant auth login --profile admin --scope org:admin`.